Dmitri runs a small leather workshop with an Etsy shop. He would like help making his wallets and belts easier to find in search, but he has two worries: that a tool might edit his listings without asking, and that he would have to hand over his entire catalogue just to try it.

The SEO Optimize Listing for Etsy plugin, offered in the Claude marketplace, addresses both. It can work on one Etsy listing or on a whole group of listings, so Dmitri can begin with a single wallet and move on to a larger batch later. On control, the plugin's marketplace listing states: "You approve every change." For batches, its optimize-many-listings skill shows a preview and asks for approval before changes go to Etsy. He adds the plugin with the "Add to Claude" button on its marketplace page.